**Questions and answers: monitoring and comment tracking in regulatory-legal**

*What does the plugin record about its monitoring?*
In Anthropic's claude-for-legal repository, the skill `/regulatory-legal:cold-start-interview` adds a "Feed configuration" block to the regulatory-legal plugin's config. The template covers free feeds, paid feeds and manual entry, and it ends with three lines:

```markdown
**Comment tracking:** [Enabled / Disabled]
**Default comment decision owner:** [name]
**Check cadence:** [daily / weekly]
```

*What watches the feeds?*
An agent named `reg-change-monitor` does. If a regulatory change matches something in the user's policy library, the indexed set of internal policies, the agent flags that change for a gap-check.

*Where do comment deadlines show up?*
The command `/regulatory-legal:comments` tracks comment periods for NPRMs, which are proposed rules. It shows which periods are open and when comments are due, and it keeps a decision log on whether to file.

*Who decides whether to file?*
The config has a field for the default comment decision owner, which holds a name recorded during the interview when comment tracking is turned on.

*How often can checks run?*
The template offers two values for check cadence, daily and weekly.

*Which settings do users revisit?*
According to the skill, check cadence is one of the three settings that people tune most often. The other two are the watchlist, which names the regulators that the user actually cares about, and the materiality threshold, which separates immediate items from digest items and FYI items. The skill adds that a digest that seems too noisy or too quiet can usually be fixed in this configuration.